**Do tool calls wait for an Inference hooks verdict?**

Inference hooks can hold the tool calls of an inspected request until a verdict arrives, in addition to inspecting the prompt itself. The Compliance API's effective organization settings response reports this tool-call behavior as `validate_tool_calls`, inside the `inference_hooks_configuration` setting. Prompt inspection has its own flag, `validate_prompts`, which takes effect while `enabled` is true. If prompts are not being validated, tool calls are not either, so a false `validate_prompts` always comes with a false `validate_tool_calls`. The endpoint is GET `/v1/compliance/organizations/{organization_id}/settings`.